**Tool reference: the CourtListener plugin for Claude**

The CourtListener plugin links Claude with CourtListener, the legal research platform of Free Law Project, so that research can draw on millions of court records. A tool is a named operation that the plugin makes available to Claude, and the plugin's Claude marketplace listing names 14 of them. They fall into three groups.

| Group | Count | Tools |
|---|---|---|
| Search and data retrieval | 7 | `search`, `get_endpoint_schema`, `call_endpoint`, `get_endpoint_item`, `get_choices`, `get_counts`, `get_more_results` |
| Citations | 3 | `extract_citations`, `analyze_citations`, `resume_citation_analysis` |
| Alerts | 4 | `create_search_alert`, `delete_search_alert`, `subscribe_to_docket_alert`, `unsubscribe_from_docket_alert` |

Half of the total belongs to search and data retrieval. Three of those seven names contain the word "endpoint" (`get_endpoint_schema`, `call_endpoint` and `get_endpoint_item`), while the other four are `search`, `get_choices`, `get_counts` and `get_more_results`.

Citations form the smallest group. Its three names begin with different verbs, namely extract, analyze and resume: `extract_citations`, `analyze_citations` and `resume_citation_analysis`.

The alert tools come in two pairs, and each pair has its own verbs. Search alerts are created and deleted, with `create_search_alert` and `delete_search_alert`. Docket alerts are subscribed to and unsubscribed from, with `subscribe_to_docket_alert` and `unsubscribe_from_docket_alert`. Seven retrieval tools, three citation tools and four alert tools add up to the 14 that the CourtListener listing shows.